# Three ways to hold something down in the Claude computer toolset

`BetaComputerToolUseBlock`, in the Claude beta Messages API, is a union of 17 block types, one for each action of the computer toolset. Its members cover `key`, `hold_key`, `type`, `cursor_position`, `mouse_move`, `left_mouse_down`, `left_mouse_up`, `left_click`, `left_click_drag`, `right_click`, `middle_click`, `double_click` and `triple_click`, among others. Three mechanisms in the toolset keep a key or button pressed, and they differ in what is held and how the hold is specified.

| Mechanism | What is held | How it is specified |
|---|---|---|
| `hold_key` action | A key or key combination | `text` and `duration` in seconds, maximum 300 |
| `text` field on `scroll` | A key combination, during the scroll | An optional string or null |
| `left_mouse_down` action | The left mouse button | Pressed at the current cursor position |

With `hold_key`, holding is the whole action. `BetaComputerHoldKeyInput` names the keys in `text`, written in the same key syntax as the `key` action, and holds them for the stated duration.

On `scroll`, the held keys accompany another action. `BetaComputerScrollInput` accepts `text` values such as "ctrl", "shift" or "ctrl+shift". Its other optional, nullable field is `coordinate`, a pair of numbers giving pixels from the left edge and pixels from the top edge.

For the mouse, pressing and releasing are two actions: `left_mouse_down` presses and holds the left button, and `left_mouse_up` releases it. A drag between known points has its own action, `left_click_drag`, which runs from `start_coordinate` to `coordinate`.